# How remote Claude Code sessions end

A long Claude Code task can be followed from a phone or browser in two ways, and each one stops for its own reasons. Those reasons follow from where the work runs.

Remote Control is a window into a session that runs locally the entire time. Because Claude stays on your machine, it can reach your filesystem, MCP servers, tools, and project configuration. That makes Remote Control the right pick when work has already begun on your machine, or when the task depends on something no other machine has. It is offered on Pro, Max, Ultra, Team, and Enterprise plans, but not with API keys, and on Team and Enterprise an Owner must first enable its toggle in Claude Code admin settings.

The local session needs two things: a computer that stays on and a `claude` process that keeps running. The two are separate. If the laptop sleeps, Claude Code reconnects automatically when the machine comes back online. If you quit the terminal app or stop the process, the session goes offline even though the computer is still on, and the Claude app shows it that way when you check later.

A cloud session runs in a cloud VM, so closing your laptop doesn't interrupt it. Pro, Max, Ultra, and Team plans can use it, as can Enterprise users with premium seats or Chat + Claude Code seats. Inactivity is what ends it: after an idle period the session stops and its VM is reclaimed. You can reopen it and get the conversation history back. Anything still running in the background at that moment is lost, so a long test run that hadn't finished is gone.